A freelance translator works entirely alone and suspects that business automation is built for companies far larger than hers. She also dislikes annual contracts. Her brother, who runs a repair garage with three mechanics, wants to know whether he would need something different.

Claude for small business, Anthropic's offering of ready-to-run workflows for owners, fits both of them. Anthropic says that most owners using it run businesses under ten people, and that many of them are solo.

The plan depends on headcount. Anthropic recommends the Pro plan for one person, which suits the translator, and the Team plan for a business with more than one person, which suits the garage. Both plans are month to month. Current prices are on Anthropic's pricing page.